Is a session's title locked along with its model and system prompt? In the Claude Managed Agents beta it is not, and neither are the session's metadata and budget cap. The restriction that allows just `tools` and `mcp_servers` to change after creation applies to the configuration that a session takes from its agent. Separate session-update paths exist for the fields named `title`, `metadata` and `budget`.